**Q: Row 1 of the shortlist goes in first, right? (Claude API cost-optimization report.)**

No. That table sorts levers, the individual ways to cut spend, by how much each could save at most. It says nothing about when each diff is applied. Because the mistake is easy to make, the table carries a fixed caption:

```
ranked by savings ceiling, not application order
```

For the sequence, look at the proposed changes, which are numbered separately: free wins such as prompt caching come first, effort and budgets next, and model choice last. A lever with the largest ceiling can therefore be the final diff. If you write one of these reports, keep the caption on the table so nobody reads the ranking as the diff sequence.